**Q: We're still on `claude-opus-4-6` and I figured schema-constrained JSON was only for the newest Claude generation. Do we have to upgrade first?**

No upgrade is needed, since `claude-opus-4-6` is supported. Structured outputs make Claude's response follow a JSON schema, and sending that schema as raw JSON works on these models:

- Opus: `claude-opus-5-6`, `claude-opus-5-5`, `claude-opus-5`, `claude-opus-4-8`, `claude-opus-4-7`, `claude-opus-4-6`, `claude-opus-4-5-20251101`
- Sonnet: `claude-sonnet-5-6`, `claude-sonnet-5-5`, `claude-sonnet-5`, `claude-sonnet-4-6`
- Haiku: `claude-haiku-5-5`, `claude-haiku-4-5-20251001`
- Fable: `claude-fable-5-2`, `claude-fable-5-1`, `claude-fable-5`
- Mythos: `claude-mythos-5-2`, `claude-mythos-5-1`, `claude-mythos-5`, `claude-mythos-preview`

That makes 20 model IDs. On the Claude API, put one of them in the Messages API request's `model` field and pass the schema in `output_config.format`.